**Is curl mandatory for getting GitHub's identity token for Claude federation, or does an existing action cover it?**

Curl is optional. The `actions/github-script` action offers the same capability in JavaScript through `core.getIDToken(audience)`, which returns the GitHub OIDC identity token for the audience that you pass. For Workload Identity Federation with the Claude API, where that token is exchanged for a short-lived Anthropic access token, pass `https://api.anthropic.com` and write the result to disk:

```yaml
- name: Fetch GitHub OIDC token
  uses: actions/github-script@v8
  with:
    script: |
      const fs = require('fs');
      const token = await core.getIDToken('https://api.anthropic.com');
      fs.writeFileSync('/tmp/gha-jwt', token);
```

The job still needs the `id-token: write` permission, since GitHub issues identity tokens only to jobs that request them explicitly.